**Will an IC memo from Claude follow our house format?**

Our investment committee memos are long and the partners are strict about the template. Sections written at different times also tend to drift apart. Is Claude going to give me something generic?

**Answer:** It doesn't have to be generic. Claude for Financial Services can follow your firm's standard templates when it generates investment committee documentation. It can also maintain consistency across the different sections of a lengthy document, which addresses the drift you describe. As for content, the memos it generates include financial analysis, market research and the investment rationale.